`extra_hosts` in `docker-compose.yml` keeps a dotless hostname such as `proxy` working when self-hosted Claude Managed Agents on Docker Compose is upgraded from 0.17.0 or earlier. Such names stop resolving. If one appears in an `issuer_url`, a vault credential, or a URL that an existing session uses, keep it, because tokens and credentials depend on it. Map it to its address under `extra_hosts` for `cma-server`, and repeat the mapping for any `cma-egress` service. Any other dotless name for an outside host should become the fully qualified name.